**Q: Three `Verified` lines from cosign on our Claude Enterprise MCP tunnel release. What now? We pull everything from our own private registry.**

Three lines mean the Helm chart, `tunnel-gateway`, and `tunnel-client` all passed the signature and provenance checks, so deploy by those same digests. For a private registry, copy the verified release to it.

In a Docker Compose install, the image digests go in the deployment's `.env` file:

```bash
PROXY_IMAGE=us-docker.pkg.dev/anthropic-public-registry/images/tunnel-gateway@<gateway-digest>
TUNNEL_CLIENT_IMAGE=us-docker.pkg.dev/anthropic-public-registry/images/tunnel-client@<client-digest>
```

Since you're copying the release, put your copies' addresses in `PROXY_IMAGE` and `TUNNEL_CLIENT_IMAGE` in place of the public ones. Run the cosign check again before each later install or upgrade.